# Sign-off checklist for an `org:admin` federation rule

Use this list when a colleague asks you to approve organization-admin access for a CI workload on Claude Platform. The request concerns Workload Identity Federation (WIF), where a federation rule lets a matching workload obtain a token that acts as a service account.

**1. Confirm the reach.** A token with the `org:admin` OAuth scope covers the entire organization. The WIF Admin API endpoints require that scope on every call and disregard workspace bindings.

**2. Confirm that a person creates the rule.** The rule needs `oauth_scope: org:admin`, and it must be made in the Claude Console, once per organization. A pipeline cannot grant itself this access.

**3. Confirm the target.** The service account must have `organization_role` set to `admin`. On the Workload identity page (`platform.claude.com/keys/workload-identity`), select **Connect workload** and choose `org:admin` as the OAuth scope under **Advanced rule options**. The wizard then either creates a service account with the Admin organization role or asks for an existing admin one.

**4. Count the workloads.** One rule for one trusted workload, such as a GitHub Actions workflow in the infrastructure repository, is enough to manage federation issuers and every workspace-scoped rule through the API.

**5. Read the last character of `subject_prefix`.** The value matches exactly unless it ends in `*`.

| Value | Verdict |
|---|---|
| `repo:my-org/my-repo:ref:refs/heads/main` | Approve if `main` is a protected branch. |
| `repo:my-org/my-repo:*` | Reject. |

The wildcard form also matches `pull_request` runs, including those triggered from forks. Anyone able to open a pull request against the repository could then mint an `org:admin` token.